Clicking **Connect** on an organization's first Jira & Confluence credential in Claude Tag can put Atlassian access into all workspaces and channels immediately. Anyone planning a narrower rollout should look into where the connector will apply ahead of that click, since the credential takes effect at the moment of saving. This everywhere-at-once behavior belongs to the first credential for any service that is added from the **Claude's connectors** tab.